# Worked example: leave it, retest, or report? Three auto mode results on self-hosted Claude Code runners

Priya operates a Claude Code self-hosted environment, a public beta feature on Team and Enterprise plans that runs cloud sessions on her company's own runners. Her runners and sessions use v2.1.341 or later, which logs an `auto mode server check` line stating whether auto mode's server-side classifier review reached a session. The line's wording can change in any release. Three sessions need a decision.

**Session A** came from Claude Tag, through a channel in a scope an Owner routed to the environment. Its line ends `off reason=set_by_server`. Anthropic hasn't turned the review on for her organization's Claude Tag sessions, so this result needs no fix, and `off reason=anthropic` would need none either. Priya leaves her setup as it is.

**Session B** is a test she started at claude.ai/code. Its line ends `off reason=rules_too_large`. Only `network_or_provider`, `variable_off` and `betas_off` have their own specific fixes. For `rules_too_large`, `anthropic`, `set_by_server` or any other reason, the step is to test again later. The Claude Tag exception doesn't cover this session. It also wouldn't cover `rules_too_large` on a Claude Tag session, since it applies only to `anthropic` and `set_by_server`. Priya retests the next day, sees the same reason, and reports an issue with the session's ID.

**Session C** produced no check line. Priya verifies auto mode and the version, looks for rejections at her gateway, confirms that her wrapper script keeps file descriptor 3 attached, and reads the `[runner:warn]` lines since the runner last started. None of these explains the gap, so she reports an issue and includes that session's ID as well.